`betas`, `mcp_servers` and `tools` are the three Python SDK arguments that turn an ordinary Claude request into an MCP connector (beta) request, in which Claude calls tools on a remote MCP server. They join the usual `model`, `max_tokens` and `messages` on `client.beta.messages.create(...)`. This call connects Claude Opus 5.6 to `https://example/sse`:

```python
client.beta.messages.create(
    model="claude-opus-5-6",
    max_tokens=1024,
    betas=["mcp-client-2025-11-20"],
    mcp_servers=[{"type": "url", "url": "https://example/sse", "name": "example-mcp"}],
    tools=[{"type": "mcp_toolset", "mcp_server_name": "example-mcp"}],
    messages=[{"role": "user", "content": "Which tools can you use?"}],
)
```